**When the values are already readable**

Ngozi runs the tooling for a school sports day and is building a Model Context Protocol (MCP) server that asks each teacher which house team their class belongs to. The teams are simply Red, Green and Blue. She has been writing a value-and-label pair for each one, repeating the same word twice.

She can drop the pairs. `UntitledSingleSelectEnumSchema` is the MCP elicitation schema (for `elicitation/create` forms, schema version 2026-07-28) that lets a user pick one value from options without display titles. It requires `type: "string"` and an `enum` array of strings. The `title`, `description` and `default` properties are optional. MCP's example has the shape she needs:

```json
{
  "type": "string",
  "title": "Color Selection",
  "description": "Choose your favorite color",
  "enum": ["Red", "Green", "Blue"],
  "default": "Red"
}
```

Ngozi only has to reword `title` and `description` so that they ask about house teams.